# Which Claude for Small Business skill fits the job?

The Claude for Small Business plugin, once installed and set up in Claude, turns a short prompt into a multi-step workflow across accounting, payments, CRM and email. A skill is a set of instructions that Claude follows for a particular job. This guide matches three common needs to the plugin's skills; it also includes others, such as `/invoice-chase`.

**You want a quick read on the whole business.** Choose `/monday-brief`. Claude consults each connected tool, taking cash and receivables from accounting, the sales trend from the payment processor, pipeline from the CRM, the week's events from the calendar and urgent items from email. The result is one page that can be scanned in a minute.

**Your accountant needs the month's books.** Choose `/close-month`. It ends in a close packet, which consists of a spreadsheet showing every transaction as matched or flagged and a one-page plain-English summary. Claude prepares that reconciliation, while you and your accountant decide what changes in the books.

**You need to know whether cash covers payday.** Choose `/plan-payroll`. From your bank balance, open invoices, bills due and incoming settlements, Claude builds a 30-day cash view that marks the low point and the payroll dates. You review it and decide whether to chase overdue invoices or skip ahead to the next payroll.

**What customizing the plugin adds**

| Skill | After customization |
|---|---|
| `/monday-brief` | Claude leads with what matters most for your business. |
| `/close-month` | Claude follows your category conventions and the flags you care about. |
| `/plan-payroll` | Claude knows your team and how each customer pays. |